"Compare products across sites" is one of the Claude in Chrome use cases on Claude Academy. It deals with using Claude in Chrome to compare products across different websites. The listing carries the tag Personal and a time of 15 minutes, and it appears under "More ways to use Claude" at academy.claude.com/use-cases.